# Worked example: checking a file download in the Skills Cookbook

A contributor to the Skills Cookbook (`anthropics/claude-cookbooks`) has written a cell that asks Claude's Skills for an Excel workbook. She follows the download test in the project's Claude Code guide, `skills/CLAUDE.md`.

She runs the cell that generates the file, then checks the response for a `file_id`, the identifier by which a generated file is retrieved. The helpers come from `file_utils.py`:

```python
from file_utils import extract_file_ids, download_all_files
file_ids = extract_file_ids(response)
```

Next she uses `download_all_files()`, confirms that the workbook is in `outputs/`, and opens it in its native app to validate it.

On a later download, the summary shows `[overwritten]` because a file already existed there. Overwriting is the helper's default. To keep an existing file, she would set `overwrite=False`.

She then edits `file_utils.py`, but the running notebook does not reflect the change. Either restarting the kernel or reloading the module fixes that:

```python
import importlib
importlib.reload(file_utils)
```

Before committing, she works through the guide's testing checklist. She restarts the kernel and runs all cells, verifies that every download works, looks in `outputs/` for the generated files, and confirms that they open correctly in native apps. She updates the `skills_cookbook_plan.md` checklist and tests once more in a fresh virtual environment.